Amara, a contractor on a retailer's mobile app, works on a laptop where the client's IT group controls which sites her tools can contact. Her code is on bitbucket.org, and her attempt to have a pull request opened went nowhere.

The tool was `/ship`, the Claude Code command that opens pull requests and merge requests. On GitLab, Bitbucket, or Azure DevOps, it can print `Claude Code's network settings, your organization's policy`. Those words mean that a setting or a policy stops the web API call to the host. One example is the host being listed in `sandbox.network.deniedDomains`. Another is a managed domain allowlist that lacks `api.bitbucket.org`.

When a network setting is the cause, Amara changes it only if whoever set it agrees, so she asks the IT group first. If they decline, or if a policy is what stops the call, she pushes the branch herself.